Part of a fresh usage window can be spent without any new request if you use Claude Code Projects, a public beta feature. Threads, the sessions Claude runs for each task, wait when they hit your plan's limit and by default pick up again at the reset, drawing on the new window. The project setting **Continue threads automatically when usage limits reset**, on by default, controls this. When the plan's included usage isn't enough, the way to get more is adding usage credits to your subscription.